The Open models of Claude in Amazon Bedrock number six on the `bedrock-mantle` endpoint. Amazon Bedrock sets access criteria for each Claude model individually, and Open means that the model is available to all Amazon Bedrock customers.

| Model | Model ID |
| --- | --- |
| Claude Fable 5.1 | `anthropic.claude-fable-5-1` |
| Claude Fable 5 | `anthropic.claude-fable-5` |
| Claude Opus 4.8 | `anthropic.claude-opus-4-8` |
| Claude Opus 4.7 | `anthropic.claude-opus-4-7` |
| Claude Sonnet 5 | `anthropic.claude-sonnet-5` |
| Claude Haiku 4.5 | `anthropic.claude-haiku-4-5` |